A developer whose agent is built on the SDK's tool runner, and who now wants a minutes-long job to run in the background while Claude continues, has to change approach. The feature needed here is async tools, and the tool runner has no support for it. The replacement is a hand-written loop that sends requests straight to the Claude Messages API. Launching the slow work, answering wait calls, sending results that come in late and ending any call that the program stops all become that loop's duties.